**Following participants, hosts and names in the Zoom Video SDK**

To follow who is in a Zoom Video SDK session on Windows, an app watches five `IZoomVideoSDKDelegate` methods whose parameters differ. Arrivals and departures come as an `IVideoSDKVector<IZoomVideoSDKUser*>*` list alongside an `IZoomVideoSDKUserHelper*`, in `onUserJoin` and `onUserLeave`. A new host is reported with that helper plus one user, in `onUserHostChanged`. A change of manager status or of a display name passes just the affected user:

```cpp
void onUserManagerChanged(IZoomVideoSDKUser* user) override {
    // Called when manager status changes
}
void onUserNameChanged(IZoomVideoSDKUser* user) override {
    // Called when user name changes
}
```